A developer who wants a large tool input, such as a file body, to stream in fragments with no long silent gap can get that behavior on Microsoft Foundry, Vertex AI, Amazon Bedrock, Claude Models on Google Cloud (Anthropic managed), Claude Platform on AWS, and the Claude API itself. All models on those platforms have it. The switch is the per-tool setting `eager_input_streaming: true`. One caution applies to Bedrock: if an older deployment (Haiku 4.5, Sonnet 4.0 / 4.5, Opus 4.5 / 4.6) responds with a 400 error, remove the field there.